An intern at a meal-kit company is told to size up two rival services by Friday. He knows their names but has only a rough idea of his own employer's pitch, and he wonders whether that is enough to begin.

For the `competitive-brief` skill in the Marketing plugin of Anthropic's `knowledge-work-plugins` repository, it is enough. The only required input is the name of one or more competitors. Context about the user's own company or product is optional but recommended, and it has three parts: what the company sells and to whom, its positioning or value proposition, and the key differentiators it wants to highlight. Supplying that context changes the result, because the brief's messaging comparison matrix includes the user's company only if positioning context was provided. The intern would do well to collect those details from his manager first.